**Q: My shell already exports `ANTHROPIC_API_KEY`, but one Go script should use a different key. How do I set it explicitly?**

Hand the key to the client constructor as an option. In the Anthropic Go SDK, that option lives in a separate package, `github.com/anthropics/anthropic-sdk-go/v2/option`, which you import next to the main one:

```go
import (
	"github.com/anthropics/anthropic-sdk-go/v2"
	"github.com/anthropics/anthropic-sdk-go/v2/option"
)

func main() {
	client := anthropic.NewClient(
		option.WithAPIKey("my-anthropic-api-key"),
	)
	_ = client
}
```

Your other programs can keep calling `anthropic.NewClient()` with no arguments. When no key is supplied in code, the API key defaults to `os.LookupEnv("ANTHROPIC_API_KEY")`, so the exported variable is what those clients use.